**`Invalid model parameter` on Microsoft Foundry, right after a colleague reorganized our Claude deployments. Fix?**

Two things resolve this error for Claude in Microsoft Foundry. Set `model` in the request to your deployment name; C# and Go code spells the field `Model`. Then open the Foundry portal and confirm that a deployment with that name exists and is configured correctly. Given the reorganization, compare the names carefully. A deployment is named after its model ID by default (for example, `claude-sonnet-5-6`), yet custom deployments can carry different names, and the request must use the deployment name even where it differs from the model ID.